An IT administrator at a mid-sized company notices that a few people in each department have built their own automated routines, while their colleagues have none. She wants each department to work from one chosen set that she hands out. In Anthropic's Claude Cowork maturity model, published in the guide "Deploying Claude across your organization," this is Level 4, the top of five levels: creating a plugin for every department. Sales, Legal, Finance and Marketing each run their own curated, admin-provisioned bundle, meaning that its contents are selected and an administrator supplies it. The guide's example is Anthropic's own Legal plugin, encoded once and shared with the whole team. Level 4 builds on the lower rungs, including skills at Level 2 and bundled, scheduled skills at Level 3, and the guide says nobody needs to reach it in the first month.